A systems administrator inherited a Claude organization from a predecessor who left no notes. Staff tell him that logging in with the company account worked, stopped, and then worked again, and he wants the sequence of events instead of hearsay.

The Claude Compliance API records the lifecycle of an organization's single sign-on (SSO) connection with four activity types. `org_sso_add_initiated` means SSO setup was initiated. `org_sso_connection_activated`, `org_sso_connection_deactivated` and `org_sso_connection_deleted` mean the connection was activated, deactivated and deleted. The `activity_types[]` parameter takes an array, so one query covers all four:

```
GET /v1/compliance/activities?activity_types[]=org_sso_add_initiated&activity_types[]=org_sso_connection_activated&activity_types[]=org_sso_connection_deactivated&activity_types[]=org_sso_connection_deleted
```

This filter cannot be combined with `exclude_activity_types[]`. He pages through the results until `has_more` is `false`.